**Varying the prompt handed to an SDK that keeps your history**

A team lets the Claude Agent SDK keep its conversation history but passes a regenerated system prompt partway through. That team can't count itself unaffected, because the SDK's exemption requires the system prompt to stay the same. Conversations whose history is managed by Claude Code, claude.ai, or Claude Managed Agents need no changes and carry no such condition. The exemption in question is from work on the prefix check, which models with preserved thinking such as Claude Opus 5.5 run on thinking blocks sent back to them.